**Four Anthropic speakers in one main-stage hour**

Angela Jiang, Cat Wu, Dianne Penn and Katelyn Lesse, each listed with Anthropic as their affiliation, were billed together for a single hour on the main stage, starting at 09:00 and ending at 10:00. No other talk or workshop appeared on the agenda before or during that slot. The session was the opening keynote of Anthropic's Code with Claude event in Tokyo.